A connector can be authenticated and still be switched off for one particular chat. In `ListConnectors` output that state appears as `connected: true` alongside `enabledInChat: false`, and the right response is to let the advisor know the connector can be enabled there, not to describe it as unconnected. An absent or `null` `connected` value signals unknown status rather than disconnection. For these cases, Claude is directed to read `enabledInChat` instead of `connected`, an instruction found in the portfolio-rebalance-review skill of Anthropic's Claude for Financial Advisors plugin.